**A `Daily Report` workflow for the Claude Code GitHub Action**

The `Daily Report` workflow below runs at 09:00 UTC each day and asks `claude-opus-5-5` to summarize yesterday's commits and open issues. Its `claude_args` input selects that model and allows two GitHub MCP tools. There is no checkout step, because those tools let Claude read commits and issues through the GitHub API.

```yaml
name: Daily Report
on:
  schedule:
    - cron: "0 9 * * *"
jobs:
  report:
    runs-on: ubuntu-latest
    permissions:
      contents: read
      issues: read
      id-token: write
    steps:
      - uses: anthropics/claude-code-action@v1
        with:
          anthropic_api_key: ${{ secrets.ANTHROPIC_API_KEY }}
          prompt: "Generate a summary of yesterday's commits and open issues in ${{ github.repository }}"
          claude_args: |
            --model claude-opus-5-5
            --allowedTools "mcp__github__list_commits,mcp__github__list_issues"
```